Amazon Bedrock (bedrock-runtime) is the one exception to the retirement of a Sonnet model whose tool overhead is 496 or 588 tokens. The lower figure applies with a `tool_choice` of `auto` or `none`, and the higher one with `any` or `tool`. Both describe the tool use system prompt that is added automatically to requests supplying one or more tools. The model in question is Claude Sonnet 4.5.